**Q: Am I right that QuickDesign's MCP tool list goes beyond ad spying, with things like pricing lookups and my saved work?**

That's correct. Four tools in the quickdesign skill's MCP tool table fall outside Spy Brands, the competitor ad library. All four are listed at a cost of 0 and labelled "(Phase 2)":

- `quickdesign_models` lists active AI models with their categories and cost shape.
- `quickdesign_calculate_cost` computes the exact credit cost for a model plus params.
- `quickdesign_design_list` lists the user's saved designs.
- `quickdesign_brand_scrape` performs a Brand DNA scrape of colors, fonts and logo.

None of these generates images or video. Paid generation is deferred on the MCP path and is currently available only through the QuickDesign CLI.